**Q: My Claude Code refusal count looks inflated. I found two `api_refusal` events in one turn, and others the user swears they never saw. Duplicate logging?**

That pattern can come from model fallback, so check `server_fallback_hop` on the `claude_code.api_refusal` OpenTelemetry event.

A value of `true` means the API's server-side model fallback already retried that refusal on a different model, so the user never saw that particular refusal. A value of `false` means the request ended in a refusal.

If the fallback model refuses as well, one turn can emit both: first a hop event with `true`, then a later final event with `false`. To count only requests that actually ended in a refusal, filter on `server_fallback_hop` being `false`.